**Q: I'm new to nested subagents in Claude Code. With `CLAUDE_CODE_FORK_SUBAGENT=0` set, what happens when a subagent starts subagents of its own, and is there a time limit?**

A: Since Claude Code 2.1.328, a subagent waits for its own subagents by default when `CLAUDE_CODE_FORK_SUBAGENT=0` is set. That applies in `claude -p`, the Agent SDK, desktop and VS Code.

There is a limit to know about in `claude -p`. With the same setting, a background subagent and the subagents it waits for all count against one 10-minute wait. If your chain of subagents needs longer than that, raise the environment variable `CLAUDE_CODE_PRINT_BG_WAIT_CEILING_MS`.